Dmitri designs interfaces, and he has been asked to sketch a preferences screen for an Electron desktop app with Zoom meetings built in. To plan the tabs, he wants to see how Zoom's configuration modules are divided.

In the partner-built Zoom plugin for Claude, found in the anthropics/knowledge-work-plugins repository on GitHub, the module map for the Electron Meeting SDK has a group called "Settings". It holds the `zoom_setting` module plus four more: `zoom_setting_audio`, `zoom_setting_video`, `zoom_setting_share` and `zoom_setting_recording`. The map lists them as these files:

```
module-zoom_setting.md
module-zoom_setting_audio.md
module-zoom_setting_video.md
module-zoom_setting_share.md
module-zoom_setting_recording.md
```

That gives Dmitri four named areas to consider for tabs: audio, video, share and recording. The names use the singular `setting`, although the group heading is plural, which matters when he searches for a file.